A freelance developer building a tutoring site notices that when a student switches off their camera, her cleanup code sometimes has one thing to remove from the page and sometimes a list. She wants removal to work in both cases.

In the Zoom Video SDK for Web, `await stream.detachVideo(userId)` can hand back either a single element or an array of elements. Here `stream` is the media stream from `client.getMediaStream()`. The Video SDK Web reference in the partner-built Zoom plugin (anthropics/knowledge-work-plugins) handles this by testing the return value with `Array.isArray` before taking anything out of the DOM:

```javascript
const elements = await stream.detachVideo(userId);
if (Array.isArray(elements)) {
  elements.forEach(e => e.remove());
} else {
  elements.remove();
}
```

When the result is an array, each entry gets its own `.remove()` call. Otherwise the one element is removed directly.